**How a `model` override treats `inference_geo`**

A `model` override at session creation in Claude Managed Agents decides the session's geography pin whether or not it mentions one. If it includes `inference_geo`, that value is applied, just as an `effort` value in the override is. If it omits the field, the agent's pin is cleared for that session, because the override replaces the `model` object in full.

Override that pins the session:

```json
{"id": "claude-opus-5-6", "inference_geo": "us"}
```

Override that leaves it unpinned:

```json
{"id": "claude-opus-5-6"}
```